**Q: Planning a Claude scheduling agent in Python. A request like "standup every Monday for 4 weeks" has me stuck: how many tool calls should my code expect, one or four?**

Your code doesn't have to predict it. An agentic loop on the Claude API might run once or several times, depending on how the model (here `claude-opus-5-6`) breaks the task down. Rather than counting, the loop reads `stop_reason` on each response:

```python
while response.stop_reason == "tool_use":
    ...  # run the tool, append the result, request the next response
```

A value of `"tool_use"` means Claude is waiting for a tool result, so the body runs again. Any other value ends the loop. The same code therefore handles the standup request whether it resolves in a single iteration or in several.